`Resource: "*"` is the scope on which a policy of your own must allow the `aws-external-anthropic` actions for setting up Enterprise Frontier Safeguards, a beta on Claude Platform on AWS. The IAM principal you sign in with needs permission to set up storage, and actions such as `RegisterAccountExternalStorage` supply it. Allow them even when the page "IAM actions for Claude Platform on AWS" omits them. Alternatively, the `AnthropicFullAccess` policy already includes this storage permission.